Noor, a developer advocate, is staring at the placeholders in the form for her new Model Context Protocol (MCP) group. She understands the headings but wants to see how a real group answered them before writing her own text.

MCP points charter authors to two filled-in examples of the group charter template, one for each type of group. The Transports charter shows the template completed for a working group, and the Security charter shows it completed for an interest group.

The choice matters because sections marked **(WG only)** are required for working groups and optional for interest groups. Noor's group is a working group, so Transports is the closer model, while a colleague drafting an interest group charter would read Security. For the file itself, she still copies `.github/CHARTER_TEMPLATE.mdx` from the `modelcontextprotocol/modelcontextprotocol` repository and replaces the placeholders.